A backend engineer at a recruiting firm has a script that books, moves and cancels interview calls on Zoom. His manager now wants live status updates and thousands of calls a day, and he wonders how much the design has to grow.

The `zoom-general` skill in the partner-built Zoom plugin (Anthropic's knowledge-work-plugins repository) treats these as different use cases. Meeting Automation, meaning scheduling, updating and deleting meetings programmatically, maps to the `zoom-rest-api` skill alone. That covers his current script.

Two larger designs each need three skills together: `zoom-rest-api`, `zoom-oauth` and `zoom-webhooks`. The first creates a meeting, processes real-time updates and refreshes OAuth tokens safely in one design. The second is the High-Volume Meeting Platform: distributed meeting creation and event processing with retries, queues and reconciliation. Webhooks deliver event notifications as HTTP POST requests to his endpoint. The high-volume details are in `use-cases/high-volume-meeting-platform.md`.